Your AWS KMS key shows up in the Claude Console's list, but no workspace has been tied to it yet. That is expected on Claude Platform, where registering a key and protecting a workspace with it are separate actions. The order is to add the key, run the check on it, and only then attach it to a workspace, which is the step with no way back. These stages make up customer-managed encryption key (CMEK) setup, and they start from the **Encryption keys** list with its **Verify** button.